### Proving the pipeline can award a pass

**Asker:** Is there a way to check that my Claude eval is even capable of giving a high score, before I blame the prompt for low numbers?

**Answer:** Use an oracle run, which tests the harness on known-good input. Take the reference answers, or a variant that should score near 100%, and send them through the whole pipeline, grader included. The right moment is before the first full pass. Because the input is known to be right, the result is easy to read: if the oracle does not pass, the harness or the grader is broken. Fix that first, since low scores from such a pipeline can come from the eval's own wiring.